**Enter in Claude Code's Vim INSERT mode**

The Enter key submits your prompt even in INSERT mode when Claude Code's Vim mode, its Vim-style editor for the prompt input, is turned on. This differs from standard Vim. Inserting a newline takes a different key: use `o` or `O` in NORMAL mode, or press Ctrl+J.